Students in Noor's online course say the embedded class window rejects them: some arrive late, some mistype a number, and some try in a week with no session. She asks her developer what each code means.

In the Zoom plugin's troubleshooting guide for the Zoom Windows Meeting SDK v6.7.2.26830, several general errors concern the meeting itself:

- 4502: invalid recurring meeting with no occurrence; verify the meeting recurrence
- 102006: conference does not exist; verify the meeting number
- 102004/103001: conference already exists; use a different meeting number
- 102010/103006: attendee limit reached; contact sales for more attendees
- 102015/103011: conference is locked; contact the host to unlock

Three conditions carry a pair of codes, so the developer should match both numbers. When Noor is the host, she is the person that locked-out students need to contact.